The handoff schema of the closing-checklist skill, in Anthropic's corporate-legal plugin (claude-for-legal repository), is the format in which upstream skills pass pre-closing actions to the checklist. It has five required fields, and `category` takes one of six values. `blocking` is true unless the agreement has a materiality qualifier, and `severity` is carried from upstream under the severity-floor rule in CLAUDE.md.

```yaml
handoff:
  # Required fields
  item: "[Counterparty or action, one line]"
  category: "[Third-party consents | Shareholder / board action | Regulatory filing | Release / termination | Escrow / holdback | Closing deliverable]"
  source: "[Contract name / statutory section / VDR path + Bates]"
  blocking: true  # unless the agreement has a materiality qualifier
  severity: "[🔴 / 🟠 / 🟡 / 🟢 — carried from upstream, see severity-floor rule in CLAUDE.md]"
```